**Q: One of our telemetry destinations is disabled and nobody on the team remembers turning it off. Can the Anthropic Terraform provider tell us who did it and why?**

It can tell you whether a caller or the API did it. In the `anthropic_telemetry_destinations` data source, `items.state` says whether a destination receives deliveries and has two nested attributes, `enabled` and `disabled`. Under `disabled`, the read-only `reason` attribute shows whether a caller or the API disabled the destination and, when the API did, why. It has four nested attributes: `caller`, `invalid_address`, `redirect` and `sustained_failure`.